The replacement for a legacy workspace key, the Claude Platform API key type that acts as no one, is chosen by where the code runs. There are three cases:

* A workload with an identity provider moves to Workload Identity Federation.
* Code that you run on your own computer moves to CLI sign-in.
* Any other code moves to a personal key, which acts as you, or a service account key, which acts as a service account.

Only the third case involves creating a new Developer API key in the Claude Console.